# Troubleshooting: Validate External Key (Claude API)

The Validate External Key endpoint of the Claude API checks an External Key config against your KMS (key management service).

**The call is slow to return.** Some delay is part of the design. Anthropic carries out an encrypt/decrypt roundtrip with the configured KMS key and allows up to 30 seconds for its result. Give your HTTP client a timeout long enough to cover that wait. A roundtrip that times out is reported as `status: "failure"` with a message in `error`.

**The reply is HTTP 200, yet the key did not pass.** The HTTP code is not the verdict here. A body such as `{"error": "error", "status": "failure", "type": "external_key_validation"}` can come with a 200, so take the result from `status`.

**The reply is HTTP 403.** Inspect `error.details.error_code` in the body. This endpoint can return `sandbox_egress_restricted` there with status 403. The general HTTP errors shared by all methods are also possible.

**You are on Google Cloud (Anthropic managed) and copied the `api.anthropic.com` command.** That setup has its own URL, and its bearer token is a gcloud application-default access token, not an Anthropic API key. Compare your request with this one:

```bash
curl https://claude.googleapis.com/v1/projects/$ANTHROPIC_GOOGLE_CLOUD_PROJECT/locations/global/claudeOrganization/invoke/v1/organizations/external_keys/$EXTERNAL_KEY_ID/validate \
    -X POST \
    -H 'Content-Length: 0' \
    -H 'anthropic-version: 2026-10-21' \
    -H "Authorization: Bearer $(gcloud auth application-default print-access-token)"
```

Confirm that `ANTHROPIC_GOOGLE_CLOUD_PROJECT` and `EXTERNAL_KEY_ID` are both set, since each becomes part of the URL.